The `sub` claim of a Google identity token holds the Google service account's opaque numeric unique ID, while `email` holds its human-readable address. An Anthropic federation rule for Claude API Workload Identity Federation (WIF) should match both, as in this `match` block:

```json
"match": {
  "audience": "https://api.anthropic.com",
  "claims": {
    "sub": "104892101234567890123",
    "email": "inference-worker@my-project.iam.gserviceaccount.com"
  }
}
```

Google never reuses the numeric ID, so pinning it protects the rule if the account is deleted and another is created with the same email.